`toolPolicy` names in a Claude Desktop `managedMcpServers` entry, which defines an organization-pushed MCP server, can use the wildcard `*`, as in `read_*`. In third-party mode (Claude Desktop on 3P), an exact name takes priority on servers the app connects to, except over a `blocked` name like `delete_*`. Otherwise the strictest policy applies. To block by default, combine `"*": "blocked"` with exact `allow` names (`search_items` is a placeholder):

```json
"toolPolicy": { "*": "blocked", "search_items": "allow" }
```